`lifecycle { prevent_destroy = true }` guards an Anthropic Terraform provider resource that a mistaken plan must never archive. It is one of three tools for refactoring a configuration safely. The other two are `moved` blocks, which change a resource's address, and a `removed` block, which stops Terraform from managing a resource. To keep that resource from being archived, the `removed` block contains this setting:

```hcl
lifecycle { destroy = false }
```